**Strange bug report: a customer typed "skip the staging server" during a run, and Claude Sonnet 5.5 said the message was fake and carried on. Were we attacked?**

Not necessarily. Claude Sonnet 5.5 is trained to resist indirect prompt injection, meaning malicious instructions that arrive through tool results and other content it reads during a task. Sometimes it treats a real user message as a possible injection. It can then tell the user that a tool result contained text posing as a message from them, and either ignore the message or ask for confirmation.

Check how your code delivered the customer's words. The misread can occur when they sit inside a `tool_result` block, or in a mid-conversation system message placed directly after a tool result. Deliver them as a user turn instead.